A language-learning app generates flashcards with the Claude API and has configured a custom marker that should halt generation after the first card. The developer can't tell from the text alone whether the marker did its job or Claude simply had nothing more to write.

The `stop_reason` field of the Messages response separates the two cases. A value of `"end_turn"` means that Claude finished its response naturally. A value of `"stop_sequence"` means that generation hit a custom stop sequence, which here is the flashcard marker. In the TypeScript SDK the check is a plain string comparison:

```typescript
if (response.stop_reason === "stop_sequence") {
  console.log("Stopped at the custom marker");
} else if (response.stop_reason === "end_turn") {
  console.log("Claude finished on its own");
}
```

Other values exist as well, such as `max_tokens` and `refusal`, so the app should not assume that only these two can occur.